**Can one Claude Managed Agents session take a bunch of files, like data, config and source code together? Is there a cap?**

It can, up to a maximum of 500 files per session. Upload each one with the Files API, then add one entry per file to the `resources` array (`Resources` in C# and Go) when creating the session. In Python:

```python
resources = [
    {"type": "file", "file_id": "file_abc123", "mount_path": "/data.csv"},
    {"type": "file", "file_id": "file_def456", "mount_path": "/config.json"},
    {"type": "file", "file_id": "file_ghi789", "mount_path": "/src/main.py"},
]
```

Every entry has `type` set to `"file"` plus a `file_id`. The `mount_path`, which sets the file's location under the sandbox's uploads directory, is optional. Claude Managed Agents is in beta under the header `managed-agents-2026-04-01`.